Part of linking a cloud account to an Anthropic organization takes place inside the cloud itself, so a role on the Anthropic side doesn't cover everything. For a Google Cloud project, line up a project owner. An Azure subscription needs both directory admin and subscription owner, and an AWS account needs an AWS account admin. Each of these fills the Verification Portal prerequisite of having an admin of the cloud account.